**Why can't this tool loop change its tools between turns?**

A loop that never mentions threads may still be bound by their rules. Message threads (beta) keep a Messages API conversation on the server and accept `system` and `tools` only when the thread is created. If the platform supports threads and the installed SDK is recent enough to ship the thread helper, such as Ruby 2.2.0 or Go v2.2.0, threading is on with no opt-in. The component making that choice is the beta tool runner, whose default thread fixes both fields for the run.